**Q: I mentioned Claude in one of our Slack channels and got back only a notice that the legacy bot is retired. Other channels work. How do we fix this one?**

That channel is still set to Legacy, the earlier Claude in Slack, either directly or because it inherits the value from a scope above it. A Legacy channel answers mentions with the retirement notice and nothing else. To bring back Claude Tag (Claude in your team's Slack channels, on Team and Enterprise plans), set `Claude Tag version` to `New` in the admin console. Make the change on the channel itself or on the scope it inherits from, which is its workspace or the organization-wide Slack page. On the earlier admin page, the organization-wide equivalent is called `Default Slack access`.